A 3D-printing marketplace wants its Python agent to fetch model files from one site and repost them on another, so the developer pointed downloads at a subfolder of the upload folder. The agent fails at startup with a configuration error.

The file policy of the browser toolset (beta, Python and TypeScript SDKs) rejects overlap. It raises a configuration error for a download directory that is an upload root (a directory uploads may come from), is inside one, or contains one. Separate directories pass:

```python
from anthropic.tools.browser import BetaLocalFilePolicy

file_policy = BetaLocalFilePolicy(
    upload_roots=["/task/uploads"],
    download_dir="/task/downloads",
    expose_download_paths=False,
)
```

TypeScript uses `BetaNodeFilePolicy` with `uploadRoots` and `downloadDir`.

Linking one folder to the other is the wrong way to silence the error. The check can miss a symlink, so make sure that no symlink makes the download directory the same as an upload root or puts one inside the other.